**Why the report's latency column does not pick the winner**

Two configurations of a Claude API app can share an average latency and still differ among their slowest tasks. Latency work is judged at a chosen percentile, yet the latency column in the eval hill-climb report is a mean, so reading the winner from it answers a different question. The comparison should use the percentile itself, calculated directly from the result rows in `results.jsonl` for each configuration.